Java, C# and PHP SDK code that checks whether an agent can work during open tool calls will throw an error if the session response comes from a self-hosted Claude Managed Agents server. The check reads `async_tools`, and that server leaves the field out. Async tools should stay off on such a server anyway. The self-hosted server is a different thing from a self-hosted sandbox, so confirm which one you run.